**Decision guide: environment variable or network secret in Claude Code**

A Claude Code cloud environment can hold an API key in two ways, as an environment variable or as a network secret. Three questions help in choosing between them.

**Is it acceptable for other users of the environment to read the value?** Anyone who uses a cloud environment can read its environment variables. Variables continue to work, so they remain usable for a value that those people may see. The network secret exists as a second option, one that keeps the key out of the virtual machine (VM) in which the session runs.

**Does Claude need to see the key, or only to use it?** According to Anthropic's changelog, an API key or token saved as a network secret on an environment lets Claude call the API from any session there. Claude uses the key without seeing it. When the goal is simply for Claude to make calls to an API with that key, a network secret covers the need.

**Is the feature available on the plan and in the environment?** Network secrets are generally available in Anthropic-hosted Claude Code cloud environments on four plans:

- Pro
- Max
- Ultra
- Team

On the Enterprise plan, Owners can add network secrets.

Taken together, the answers point to a network secret when the key should stay out of the VM, the environment is hosted by Anthropic and the plan allows it. An environment variable still works otherwise, with the understanding that every user of that environment can read it.